Limiting an agent's page fetching to one part of a site, such as `example.com/blog`, cannot be expressed in a domain list in Claude Managed Agents, where web domain restrictions are in Beta. Unlike the Messages API, Managed Agents does not let a domain for the fetch tool carry a path, so the entry has to stop at the domain, as in `example.com`. The rule applies to both `allowed_domains` and `blocked_domains` when they are set on the `web_fetch` tool.